**Q: I've shipped a few Zoom integrations and am now adding Rivet's Video SDK module. Its constructor wants a client ID and secret. Which credentials does it actually expect?**

It expects Video SDK credentials. The Rivet SDK reference in the partner-built Zoom plugin for Claude notes that the constructor of Rivet's `videosdk` module uses fields named `clientId` and `clientSecret`, but those fields map to the Video SDK credentials for the app type you configure. The field names alone do not tell you which values belong in them.

The reference also attaches a warning: validate the values against the current Video SDK credential model before release.